After reorganizing a folder of reference files, a student contributor notices that one renamed page no longer seems reachable from anywhere, and an older paragraph still describes the previous layout. He asks whether either problem matters for his pull request. Both do under the quality standards in the Zoom plugin's contributing guide, found in anthropics/knowledge-work-plugins. Contributors are asked to check that moved or renamed docs still have inbound links, meaning links from other files that point to them, and to remove outdated guidance that no longer matches the current plugin structure. The guide's maintenance checklist says where to fix the first problem: update cross-links from the relevant parent `SKILL.md` files, the entrypoints of each skill directory. He restores the link there and deletes the stale paragraph.